**Q: I'm working from the initiating-coverage report template in Anthropic's financial-services repo. Am I right that the two charts I really can't drop from the financials are the revenue splits by segment and by region?**

Yes. The template, `report-template.md` in the equity-research plugin of anthropics/financial-services, marks Financials (pages 21-24) as a critical section, and it labels two charts there "MUST HAVE". The first is revenue by product or segment, which is drawn as a stacked area chart. The second is revenue by geography, which is drawn as a stacked bar chart. Keep the formats straight: the area chart belongs to the product or segment view, and the bar chart belongs to the geographic view.